A founder in event catering describes an agent that finds venues, phones them for availability, drafts quotes and then books staff. The rules for Q1, the first interview question in Anthropic's launch-your-agent skill for Claude Managed Agents, set out how Claude should respond.

Claude first lets him explain, with one open follow-up, before any reshaping or option menus. Live phone calls, like sub-second real-time reaction, are something the skill says agents truly can't do, so Claude is to say so honestly and reshape the request to the nearest can-do. Hard limits stay separate from defaults: a UI on top of the agent is fine, and gated write-actions are possible, so Claude should not undersell them.

Because he described a pipeline of many jobs, the skill captures the whole pipeline but builds only stage one that day. The rest goes into Next directions, the plan of later versions.